**Q: Shortest Python to make a memory store for Managed Agents?**

Call `client.beta.memory_stores.create` in the Anthropic Python SDK with a `name` and a `description`:

```python
from anthropic import Anthropic

client = Anthropic()

store = client.beta.memory_stores.create(
    name="Shopper Preferences",
    description=(
        "Personal shopping preferences for a single customer: "
        "sizes, style, budget, favorite brands, and materials to avoid."
    ),
)
print(store.id)  # memstore_01...
```

The result is a memory store, a named container for text files that a Claude Managed Agents agent reads and writes to remember things across sessions. The returned object's `id` starts with `memstore_`, and you pass it as `memory_store_id` when attaching the store to a session. Memory stores were in public beta as of April 2026, and their methods need a recent SDK release.